Containment, meaning knowing where suspect parts physically are, comes last of four questions that a nonconformance report must answer. It rests on how many parts are affected, a number that is rarely just the single part someone noticed. That count rests on the requirement, cited to a document and a locator, which in turn rests on the observed condition, measured where possible. This ordering, each answer depending on the previous one, is how the `ncr-writeup` skill in Anthropic's Claude for Manufacturing plugin is structured.